**Q: Scoping a project to give our customers Enterprise Frontier Safeguards. What gates should go in the plan?**

Approval comes first: Anthropic must approve your company to offer Enterprise Frontier Safeguards (EFS), and not every approved company can offer it for a promptable offering. Next, assign an Organization Admin, who performs every step in the organization that carries your customers' traffic. The setup on Claude Platform happens once: accept the terms, check access, connect your bucket, and create the workspaces. Keep that order, since some settings can't be undone. Check your platform too. Amazon Bedrock has a separate procedure for offering EFS, and for other platforms you begin with the EFS availability information.